A university's IT developer wants one spend report covering 35 research grants. Each grant number is a label on the projects it funds. His script worked in a trial with five grants, but with the full list it fails with a `400` error.

The script uses the Usage and Cost Analytics API on Claude Platform and filters by project tag, a beta capability under the header `analytics-usage-cost-2026-08-24`. A project tag has a key and a value, and here each grant number is a value. A request that filters by more than 20 tag values in total is rejected with `400`. The count covers the whole request.

The fix is to send fewer values in each request. For 35 grants, he can send one request with 20 values and another with the remaining 15.